**The `claude_proj_` condition on older unassigned usage**

The `claude_proj_` prefix decides where older unassigned usage can be listed in Claude Platform's Usage and Cost Analytics API (beta, header `analytics-usage-cost-2026-08-24`). Usage from before December 15, 2026 (UTC) that had no project when it occurred can appear under the project that its session had when the data was last calculated, but only if that project's ID starts with `claude_proj_`. Otherwise it's in the rows with no project. After a move, its tag value is the one that the new project had when the usage occurred.